**I'm new to ontologies and a bit nervous. If I run build-domain in the Timebase Atlas plugin, does it just start writing things into Atlas immediately?**

It doesn't. The `build-domain` component of the Timebase Atlas plugin, listed on the Claude marketplace, designs and builds a Timebase Atlas domain ontology from start to finish, and writing comes late in its sequence. First it interviews you. Next it plans the parts of the ontology: entity types, properties, data types and relationships. It then gets approval, and only after that does it write those definitions using the Atlas MCP tools. So you are consulted at the beginning, and the plan is approved before the writing step.